**Q: What evidence should our runbook require that the Sealed Safety Data storage setting is live?**

For an Enterprise Frontier Safeguards workspace (beta) on Claude Platform on AWS, require new objects in the bucket selected under **Sealed Safety Data storage**. Sealed Safety Data means prompts, responses and model reasoning, encrypted in Anthropic's format. Send test requests with no sensitive data, then look under `slab/` or `safeguards-data/slab/`. Objects appear there once the bucket selection takes effect. Wait 10 minutes after the first one before sending real traffic.

Put one exception in the runbook. If another workspace already sends data to the same bucket, new objects don't show that this workspace's change took effect. In that case, ask your Anthropic account team before you send real traffic.